A team running a travel-planning assistant rewrites its prompt code so that it stops modifying earlier turns. They deploy on Friday, and trips that customers started planning on Thursday begin to fail.

Claude's preserved thinking explains this. Each `thinking` block carries a `signature` that records the conversation before it. When the block is replayed, the Claude API runs a prefix check: is everything before the block unchanged? A release that changes `system` or `tools` counts as a change in every conversation already underway, even when the release is the very fix that makes the code append-only.

So the team should treat the cleanup like any other prompt change. Thursday's trips keep receiving the `system` and `tools` from their last successful request, and only conversations opened after the release get the new versions.